A student editor at a law review has received a long article full of references to court decisions. Her job is to pull out each reference and confirm that it is correct, and she wants to know whether Claude can be given tools for exactly that work.

The CourtListener plugin for Claude, which connects Claude to the Free Law Project's legal research platform, has three citation tools among its 14. A legal citation is the formal reference that identifies a court decision. The three tools are:

- `extract_citations`
- `analyze_citations`
- `resume_citation_analysis`

They go with a capability that the plugin's Claude marketplace listing states plainly: users can "extract and verify legal citations against a canonical database." That covers both halves of the editor's job, finding the references and checking them. She gets the three tools by selecting "Add to Claude" on the CourtListener listing.